In December 2026, the ticket-triage feature of a help desk product starts failing. Every call to the Messages API on the Claude API comes back as a 404 `not_found_error`, though nobody has deployed anything. The configuration names `claude-sonnet-4-5-20250929`.

That ID belongs to Claude Sonnet 4.5, which has been retired. Anthropic deprecated it on September 30, 2026, marking it as no longer recommended, and retired it on Anthropic-operated platforms on November 30, 2026. The Claude API is one of those platforms, and a retired model no longer accepts requests.

To bring triage back, the developer switches the configuration to `claude-sonnet-5-6`, the recommended replacement for Claude Sonnet 4.5. The Claude Sonnet 5.6 migration guide covers the move, so she should follow it alongside the ID change and test ticket classification on the new model.